Consider a Terraform configuration that combines the Anthropic Terraform provider with another provider, an external data source and a provisioner. All three of those extras can read whatever credentials the environment holds. If the run happens on a shared runner, a lasting high-privilege credential there is within their reach. For that reason, keep any long-lived Claude API organization admin credential off shared runners.